**Keeping signed thinking blocks intact in a Rust client**

A reply from `claude-haiku-5-5` through the Messages API can contain a thinking block with a `signature`, and that block must be resent exactly as received when the assistant turn is included in the next request. Reserializing through typed Rust structs risks losing fields that those structs omit. The Rust tutorial client for the Model Context Protocol (MCP) avoids the loss by holding each turn's blocks as a `Vec<Value>` of raw `serde_json` values in its `Message` struct, whose assistant constructor takes them as they are:

```rust
fn assistant(content: Vec<Value>) -> Self {
    Message {
        role: "assistant",
        content,
    }
}
```